**Can two of us run risk checks in parallel, and why does only one see a cost?**

*My teammate is `admin` and I'm `user` on self-hosted Claude Managed Agents. We both have the option to run a check.*

You can each start one, but only one check runs at a time. Running a check is the only action in the risk detection role table that `admin`, `developer` and `user` share. Seeing what a check cost is reserved for `admin`, which is why your teammate gets that figure and you don't.

Not every check is started by hand. The first one begins when an administrator turns risk detection on, and after that a check runs daily, at 6:00 AM UTC by default.